**Questions that decide where an agent's tools execute**

Must the tools run on infrastructure that the developer operates? Are there secrets that can't leave it? Does the work depend on binaries or data that the hosted container would lack? For a Claude Managed Agents job, answering no to all three means the `cloud` environment type fits, with tools running in Anthropic's per-session sandbox. A yes points to the other type, where the developer's own worker runs the tools: `self_hosted`.